Claude for Excel is the spreadsheet part of Anthropic's Claude for Microsoft 365. With it, a user can ask about any cell, update assumptions without breaking formulas, and build models from scratch. It also works from Word documents. When a user asks Claude to build the model behind a Word brief, Claude opens Excel, pulls the numbers from the document, and builds real formulas across multiple tabs.